**`.addResource(...)` on `SessionCreateParams.builder()`**

`.addResource(...)` adds a resource to a Claude Managed Agents session while the session is being defined in Java. Passing it a `BetaManagedAgentsGitHubRepositoryResourceParams` mounts a GitHub repository, which gives the session access to that repository's files.

```java
var builder = SessionCreateParams.builder()
    .agent(agent.id())
    .environmentId(environment.id())
    .addResource(BetaManagedAgentsGitHubRepositoryResourceParams.builder()
        .url("https://github.com/org/repo")
        .mountPath("/workspace/repo")
        .authorizationToken("ghp_your_github_token")
        .build());
```

The finished params go to `client.beta().sessions().create(...)`. The agent must already exist, since a session only refers to it.